**One class for starting, configuring and receiving Zoom captions**

Starting and stopping captions, choosing languages and handling delegate callbacks are gathered into one class in the partner-built Zoom plugin's Windows Video SDK example, published in Anthropic's knowledge-work-plugins repository. With `zoom_video_sdk_interface.h` included and the `USING_ZOOM_VIDEO_SDK_NAMESPACE` macro in place, the header declares members such as these:

```cpp
TranscriptionManager(IZoomVideoSDK* sdk);

bool StartTranscription();
bool StopTranscription();
bool IsTranscribing() const { return m_isTranscribing; }

bool SetSpokenLanguage(ILiveTranscriptionLanguage* language);
bool SetTranslationLanguage(ILiveTranscriptionLanguage* language);
std::vector<ILiveTranscriptionLanguage*> GetAvailableLanguages();
```

It also declares `SetMessageHandler` and four delegate handlers: `OnStatusChanged`, `OnMessageReceived`, `OnOriginalLanguageReceived` and `OnError`. The class is named `TranscriptionManager`.